A team cutting the cost of a Claude-powered app with an eval can lose all of its prompt-tuning work by starting it too early. If the model changes afterward, the improvements tuned against the old one no longer apply. The search order avoids this by picking the model first, holding it fixed, and only then iterating on the prompt against eval scores. That iteration on the frozen model is called the prompt hillclimb, and it is Step 3 of the cost-reduction search.